**Q: My understanding is that once a memory store on Amazon Bedrock exists, I can't switch its backend with an update. Correct?**

That's correct. In the beta Memory Stores API of Claude Managed Agents for Amazon Bedrock, the backend, typed as `BetaManagedAgentsMemoryStoreBackend`, describes where a memory store's memories are kept. It is set at creation, through `POST /anthropic/v1/memory_stores`, and it is never changed afterwards. The update endpoint, `POST /anthropic/v1/memory_stores/{memory_store_id}`, therefore does not alter it. To see an existing store's `backend`, retrieve that store by its `id`, because the items returned when you list memory stores leave the field out.